**Q: If I hardcode `claude-sonnet-5-6`, does it act like a "latest" tag that moves to a newer build over time?**

It doesn't. Every Claude model ID is a pinned snapshot, and that includes the dateless form used from the 4.6 generation onward. `claude-sonnet-5-6` is the snapshot for Claude Sonnet 5.6, and its Claude API alias is the very same string. The pointer behavior you have in mind applies only to models before the 4.6 generation, where the alias is a convenience name that resolves to a dated ID.